**First Claude project in Java. If my code sets no key and I just call `fromEnv()`, where will it search?**

In the Anthropic Java SDK v3, `fromEnv()` on a builder with no credential set uses the first of these that it finds:

1. `ANTHROPIC_API_KEY`
2. `ANTHROPIC_AUTH_TOKEN`
3. `ANTHROPIC_PROFILE`
4. the workload identity federation variables
5. the active profile on disk

The JVM system properties `anthropic.apiKey` and `anthropic.authToken` count as part of the environment, so you can supply a key or token that way too. When a key and a token are both set, the key comes first in the order and a single warning is written to `System.err`. An empty value, in a variable or a property, counts as unset.